"Replace the CA that setup created" is the procedure a Claude Enterprise MCP tunnel falls back to after a fingerprint mismatch. During a switch to a certificate authority (CA) that setup added, you print the install's CA fingerprint, and an Owner (Owner or Primary Owner) compares it with the added CA on the tunnel's page in claude.ai. If the two differ, no certificate is revoked, and the work changes from switching to replacing that CA.